Tool search on the Claude API has two `type` values, `tool_search_tool_regex_20251119` and `tool_search_tool_bm25_20251119`, and neither supersedes the other. They are variants: two search algorithms that were released together. Each also has an undated alias, `tool_search_tool_regex` or `tool_search_tool_bm25`, which the API accepts and resolves to the latest dated version.